Before uploading a custom Agent Skill to Claude Platform, check the text that describes it against three conditions: there is some text present, the length stays at or below 1,024 characters, and no XML tags appear in it. A blank value or a 1,200-character paragraph would fail these requirements. They apply to the `description` field in the YAML frontmatter of the bundle's `SKILL.md` file.